**What should the very first session of a multi-session Claude coding agent write to memory?**

In the memory tool's multisession software development pattern, that first run is called the initializer session. Its job is to set up the memory files, which persist under `/memories`, before any substantive work begins. The setup includes three things:

1. **A progress log**, tracking what has been done and what comes next.
2. **A feature checklist**, defining the scope of the work.
3. **A reference to any startup or initialization script** that the project needs.

Claude writes files with the `create` command. The file name and text here are only an example:

```json
{
  "command": "create",
  "path": "/memories/progress.txt",
  "file_text": "Done: memory setup\nNext: first feature on the checklist\n"
}
```